# Briefing: Shipping Slash Commands in a Claude Code Plugin

This briefing covers layout, naming, paths and documentation for plugin slash commands, following the command-development skill in Anthropic's plugin-dev plugin. A slash command is a Markdown file containing a prompt that Claude executes on invocation.

**Discovery.** Claude Code finds plugin commands automatically in the plugin's `commands/` directory. `commands/foo.md` yields `/foo`, labeled `(plugin:plugin-name)`. A subdirectory extends the label, so `commands/utils/helper.md` yields `/helper`, labeled `(plugin:plugin-name:utils)`.

**Namespaces and names.** The skill credits namespaces with grouping related commands logically, appearing in `/help` output, and avoiding name conflicts. For the names themselves it advises descriptive action names, hyphens in multi-word names, and possibly a plugin-specific prefix. Generic names such as test or run should be avoided.

**Paths.** Plugin commands can read `${CLAUDE_PLUGIN_ROOT}`, an environment variable holding the absolute path of the plugin. It serves to execute the plugin's scripts, load its configuration, access its templates and reference its files portably. The skill recommends it because no paths need to be hardcoded, it works across all installations, and it carries over between systems. It calls the variable essential for multi-file plugins.

**Documentation.** Four habits are recommended: comments that explain complex logic, usage examples inside comments, a list of requirements and dependencies, and versioning that notes breaking changes. The skill's example places an HTML comment beneath the frontmatter, the YAML block at the top of the file:

```markdown
---
description: Deploy application to environment
argument-hint: [environment] [version]
---

<!--
Usage: /deploy [staging|production] [version]
Requires: AWS credentials configured
Example: /deploy staging v1.2.3
-->

Deploy application to $1 environment using version $2...
```